DIR is the name that `/math-proof:siege`, the multi-agent skill in Claude Code's math-proof plugin, gives to its run directory. Unless the invoking message sets it, DIR is ./math-proof-run under the current directory. It can be set with a leading DIR token whose value is a path, quoted if the path contains spaces. Whatever the value, the skill refers to DIR by its absolute path in all its steps.